An engineering director at a mid-sized software firm wants her teams to start working with coding agents, but she worries that ordering everyone to use one tool would cost her the trust of developers who are used to picking their own. She is looking for an example of a company that spread these tools widely without forcing them.

CyberAgent is one such case, according to the description of its Code with Claude session. That description says CyberAgent drove the adoption of AI agents, Claude Code among them, across the organization without resorting to top-down mandates. It frames the result as preserving a culture where engineers choose for themselves. The director can look to that session for an account of adoption that ran across a whole organization while the choice stayed with individual engineers.